So that Claude builds voice agents in the way Vapi recommends, it has two resources from that voice AI platform to draw on. One is a set of best-practice skills that it can load. The other is Vapi's documentation, searched via the company's docs provider. Both are reached through the Vapi MCP connector, which lists `get_connection_info`, `get_api_schema` and `ask_vapi_docs` among its tools.